An IT operations analyst remembers a night when a script reported that it had paged someone, yet no phone ever rang. Evaluating Anthropic's On-Call Kit, which puts Claude in a team's incident channel, he wants to know whether a success response is trusted blindly.

The kit's `ONCALL.md` policy covers this as "page unconfirmed". If the page call returned success but the pager shows no incident within a short window, the page is treated as failed. The template's placeholder for the window is 2 minutes, and the team sets its own value. Claude then takes the fallback path chosen during setup: an @-mention of the escalation group, a post to an always-watched channel, or holding for the morning log. Both the failed page and the fallback are noted in `paging-log.md`.